A verifier working directly from the data in the Access Transparency transparency log (beta) needs four things, and the Compliance API has a read-only endpoint for each under `/v1/compliance/transparency_log/`. The public keys that sign checkpoints come from `GET /keys`. The newest signed checkpoint comes from `GET /checkpoint`. Merkle tree hashes arrive in tiles from `GET /tile/{level}/{index}`. The leaf bytes of committed events arrive in entry bundles from `GET /tile/entries/{index}`. These four make up part of a set of six endpoints, and the wire format for bundles, tiles and checkpoints is exactly C2SP tlog-tiles.